A ticketing company's developer is writing code that checks signed statements about Claude Platform access events. He needs a way to confirm that a statement belongs to his company's record, and wonders whether the identifier will change over time.

In the Access Transparency transparency log (beta), the identifier is the origin string. Each organization has a single log, and its origin is fixed in this form:

```
axt.anthropic.com/<your organization UUID>
```

The origin stays the same for the whole life of the organization, so it can sit in his configuration. Every checkpoint, the signed text document that summarizes the log, states an origin that he compares with his own. He takes the UUID from the Organization page of the Claude Console (`platform.claude.com/settings/organization`) and builds the string himself, rather than reading it from a response of the API being verified.